Azure AI resources do not support a server-side on-behalf-of token exchange, the claude-for-msft-365-install plugin states. When the Claude Office add-in calls Foundry directly without a key, each user signs in interactively through the delegated `user_impersonation` permission, which appears in the token's `scp` claim. Validation falls to Azure, since the customer runs no backend here: Azure verifies the signature and the audience `https://cognitiveservices.azure.com`, and the user's Cognitive Services User role on the Foundry resource decides whether the call is authorized.